`build-zoom-virtual-agent`, the Zoom Virtual Agent reference skill in the partner-built Zoom plugin for Claude (repository anthropics/knowledge-work-plugins), has three platform sub-skills: `web/SKILL.md`, `android/SKILL.md` and `ios/SKILL.md`. Its routing rules tell Claude which one to use. When the user asks only for a website bot embed and campaign controls, Claude should stay on the web skill. When the user asks for mobile native wrappers around web chat, Claude should route to the Android or iOS skill.